A podcast-production studio sells editing software with Claude inside, and several network clients want to choose who keeps their safety data and who reviews it. The lead developer has sketched a dozen possible architectures on a whiteboard.

Enterprise Frontier Safeguards (EFS), in beta for customer traffic and offered only with Anthropic's approval, reduces that sketch to three paths:

1. The studio holds the key and bucket, and the offering is promptable: end users send open-ended prompts and get open-ended output.
2. The studio holds the key and bucket, and the offering is non-promptable.
3. The customer holds the key and bucket, whichever kind of offering it is.

The bucket is where encrypted copies of prompts and responses go. Whichever path applies, the studio's first job is identical and happens once: accept the terms, connect its bucket and create its workspaces.